**Is MCP Apps finished, or is it still changing?**

*I'm thinking of adding an interactive UI to my MCP server. Before I put time in: is this MCP Apps thing a frozen, done extension, or are people still working on it?*

People are still working on it. MCP Apps, the extension of the Model Context Protocol (MCP) for building interactive UI applications, is under active development. That status comes with an invitation to give feedback. When you run into a problem or think of an improvement, you can open an issue at https://github.com/modelcontextprotocol/ext-apps/issues. If you would rather talk about where the extension as a whole is heading, the conversation happens in GitHub Discussions at https://github.com/modelcontextprotocol/ext-apps/discussions.